**Questions and answers: measuring a Claude skill that works with an MCP server**

*What does a skill add when an MCP server already provides tools?*
Anthropic's "The Complete Guide to Building Skills for Claude" calls this category MCP enhancement: workflow guidance layered on the server's tool access. Such a skill sequences multiple MCP calls, embeds domain expertise, supplies context that users would otherwise have to specify, and includes error handling for common MCP issues. The guide's real example is sentry-code-review from Sentry, described as automatically analyzing and fixing detected bugs in GitHub Pull Requests with Sentry's error monitoring data, obtained via Sentry's MCP server.

*How often should a skill trigger?*
The target is 90% of relevant queries. To measure it, run 10-20 test queries that ought to trigger the skill and record how many load it automatically and how many need explicit invocation.

*What governs whether it loads?*
The metadata in the skill's YAML frontmatter does, acting as the first level of progressive disclosure. According to Anthropic's engineering blog, it gives Claude just enough information to know when each skill should be used, without loading the whole skill into context.

*How is efficiency judged?*
The metric is completing the workflow in a target number of tool calls, written in the guide as X. Run one task with the skill enabled and again without it, then count tool calls and total tokens consumed.

*And reliability?*
The aim is 0 failed API calls per workflow. Watch the MCP server logs during test runs and track retry rates and error codes.

*Are these numbers pass-or-fail?*
No. Anthropic describes them as aspirational targets, "rough benchmarks rather than precise thresholds."